**Restricting compliance activities to certain organizations**

When you want activity from only some organizations rather than the whole tenant, the Claude Compliance API lets you name up to 20 of them per request. Either identifier format works: the `org_...` form or the organization's UUID. Start by calling `GET /v1/compliance/organizations` to enumerate the IDs, then pass the ones you want to `GET /v1/compliance/activities` through the array parameter `organization_ids[]`.

```
GET /v1/compliance/organizations
GET /v1/compliance/activities?organization_ids[]=org_...
```